Declaring the current organization free of protected health information (PHI) is a step to avoid for one group of companies, whether the declaration would go through the account team or through Anthropic's Verification Portal. The group consists of companies that have a Business Associate Agreement (BAA) with Anthropic and also Legacy Zero Data Retention (ZDR). Their path is a new organization, and that is where they use Enterprise Frontier Safeguards (EFS), which is in beta.